To change one sentence in a podcast transcription helper's instructions, a Go developer has been creating a whole new assistant and pasting the fresh ID into three config files.

Claude Managed Agents is built for the opposite habit: create the agent (the stored model, system prompt and tools) once, keep its ID, and update it. In the Anthropic Go SDK the call is `client.Beta.Agents.Update`, found in the `Beta` namespace. It takes the agent ID, then parameters that carry the agent's current version in `Version` together with the fields to change, such as `System`.

```go
updatedAgent, err := client.Beta.Agents.Update(ctx, agent.ID, anthropic.BetaAgentUpdateParams{
    Version: anthropic.Int(agent.Version),
    System:  anthropic.String("You clean up podcast transcripts. Keep speaker labels."),
})
if err != nil {
    panic(err)
}
```

Because an agent is immutable per version, this change produces a new version. The earlier one is not overwritten.